An internal dashboard at a freight brokerage needs a colored badge for each memory cleanup job, and the developer wants to know which labels to draw. The jobs are dreams, a research-preview feature of Claude Managed Agents that rebuilds an agent's memory store from the existing store and past session transcripts. A dream's `status` takes one of five values:

| `status` | What the badge should convey |
| --- | --- |
| `pending` | Created successfully and waiting in the queue |
| `running` | The pipeline is working, and `usage` updates as it goes |
| `completed` | Succeeded, with the new memory store in `outputs` |
| `failed` | The run stopped with an error |
| `canceled` | The run was canceled |

Three of them are terminal: `completed`, `failed` and `canceled`. The dashboard only needs to keep refreshing rows that show `pending` or `running`.